`autoModeRules` or the Beta key `sshHostSandboxUnavailable`, placed in a device profile, replaced the settings made in Setup in Claude Desktop v6.28899.2 (2026-11-19). The profile therefore had to contain everything the device needs, such as its connection to the provider. As with any device profile, a computer's first one also blocked WSL sessions until `disableWslSessions` was set to `false` machine-wide. Where settings had been made in Setup, it cut off network access for Code's shell commands on macOS and Linux until `coworkEgressAllowedHosts` was set in the profile.